# Practice problems: closing the direct route on a Helm MCP tunnel

These exercises concern a Claude Enterprise MCP tunnel installed with Helm. Its tunnel client, the component that connects to Anthropic, is being switched to a network's HTTP forward proxy.

**Problem 1.** Your stack is running, and you added the forward proxy under `mcpServers` in the chart's egress policy. Is the egress policy complete?

*Answer:* No. That situation calls for a second change, which finishes the policy by removing the pods' direct route to Anthropic. It must wait for the check showing that each pod uses the forward proxy.

**Problem 2.** The pods log `relay authenticated`. The tunnel client's `doctor` command names the forward proxy on all pods but one. May you proceed?

*Answer:* No. A client without the forward proxy's address connects directly, so it passes the log check yet loses its connection when the direct route closes. Set the address under `tunnel.client.extraEnv`, remove any `NO_PROXY` entry that matches the hostname, apply the change, and run `doctor` again.

**Problem 3.** Order these actions: (a) apply the change to the running stack, (b) remove the forward proxy's temporary `networkPolicy.egress.mcpServers` entry, (c) pass the `doctor` check on every pod, (d) point `networkPolicy.egress.anthropic` at the forward proxy.

*Answer:* c, d, b, a. The check comes before any of the three finishing steps.

**Problem 4.** Which file and which values does action (d) involve?

*Answer:* In `values.yaml`, `networkPolicy.egress.anthropic` gets the forward proxy's IP ranges and port.